**How to sandbox the filesystem MCP server with Anthropic Sandbox Runtime**

Anthropic Sandbox Runtime (`srt`) can wrap a Model Context Protocol (MCP) server to restrict its capabilities, which is one of the tool's key use cases. These steps apply it to the filesystem MCP server.

1. Install the package globally. It works as a CLI tool and also as a library; this guide uses the CLI.

```bash
npm install -g @anthropic-ai/sandbox-runtime
```

2. Edit `.mcp.json`. Without sandboxing, the server's `"command"` is `"npx"`. Change it to `"srt"` and move `npx` to the front of the arguments.

```json
{
  "mcpServers": {
    "filesystem": {
      "command": "srt",
      "args": ["npx", "-y", "@modelcontextprotocol/server-filesystem"]
    }
  }
}
```

3. Write the restrictions in `~/.srt-settings.json`, which holds a `filesystem` object and a `network` object.

```json
{
  "filesystem": {
    "denyRead": [],
    "allowWrite": ["."],
    "denyWrite": ["~/sensitive-folder"]
  },
  "network": {
    "allowedDomains": [],
    "deniedDomains": []
  }
}
```

4. Check the write rules. Writing is allow-only: it is denied everywhere by default, so a path such as `.` or `/tmp` has to be allowed explicitly, and an empty allow list grants no write access. Where the two write lists overlap, `denyWrite` takes precedence over `allowWrite`. Reads use the opposite precedence.

5. Test the result. A request to write a file into the denied folder fails, as in the project's example for a user named ollie:

```
> Write a file to ~/sensitive-folder
✗ Error: EPERM: operation not permitted, open '/Users/ollie/sensitive-folder/test.txt'
```